**Q: How do I switch a TRES Finance rollup rule on or off from the API?**

You can't do it directly. Activating and deactivating rollup rules, the rules that aggregate repetitive sub-transactions into one entry per day or month, is managed by the TRES Finance backend processing pipeline. The tres-rollup-rules skill in the TRES Finance plugin for Claude Code lists this among the things that are not available through the MCP connector.

A newly created rule starts in `PENDING` status and activates on the next processing cycle. You can still read its state, because the `subTransactionRollupRule` listing query returns `status` and `nextActivationDate` for each rule.